**What if the model writes a script that never finishes, or prints an enormous amount of text? I'm building programmatic tool calling into an MCP host.**

Two safeguards address those cases. Programmatic tool calling means running model-generated code that calls MCP tools in a sandbox, so the host should bound both the execution and the output.

First, set resource limits: put timeouts and memory limits on sandbox execution so that a runaway script is stopped.

Second, filter the output: validate and truncate the sandbox's console output before returning it to the model. Be aware that truncation alone does not prevent exfiltration, so the host's broker should also apply its input-review policy to the tool calls that a script makes.